A platform engineer at a logistics company runs a nightly job that pulls the organization's Claude token consumption into a spreadsheet. She is writing the failure handling and wants to know which errors deserve their own branch.

Her job calls the Claude API's Get Token Usage By Dimension endpoint, `GET /v1/organizations/analytics/usage`, which is in beta. It has a single endpoint-specific error code, `cmek_key_disabled`, and that code comes with HTTP status 400. The endpoint can also return the Claude API's general HTTP errors, so her handler needs a fallback for those as well.

Status 400 alone does not identify `cmek_key_disabled`, because requests from organizations with HIPAA readiness enabled also get a 400: the endpoint is unavailable to them. To recognize this specific error, she checks whether `error.details.error_code` in the response body equals `cmek_key_disabled`.